Sam keeps an inventory of credentials and wrote a job that marks an entry as retired whenever a tunnel's secret is replaced. After the latest replacement, the job retired the credential that is now in use. The mistake lies in how it reads one field from Anthropic's Compliance API. The activity type `tunnel_token_rotated` records that the Cloudflare connector secret for an MCP (Model Context Protocol) tunnel was rotated.

```
GET /v1/compliance/activities?activity_types[]=tunnel_token_rotated
```

Its `tunnel_token_id` is the id of the newly issued token, not the outgoing one. The rotation invalidates the previous token, and this activity does not record the previous token's id. Sam changes the job so that it stores `tunnel_token_id` as the tunnel's current token and retires whichever id his inventory held for that tunnel before.